**Walkthrough: renaming a shared library across forty repositories with Claude Managed Agents**

A platform team has renamed an internal logging library, and forty GitHub repositories still import the old name. They want one Claude Managed Agents session to make the change and open pull requests.

**Reaching the code.** GitHub access has two parts. Repositories are mounted in the session's sandbox, where the agent works on the files, and the GitHub MCP server is used for pull requests.

**Reaching the tracker.** The engineer who starts the job also wants the matching tickets updated in a third-party issue tracker under her own account. Her credentials for that service are registered once in a vault, which is a store of per-user credentials. At session creation the application references the vault by its ID.

**Splitting the job.** Multiagent orchestration allows the session's agent to hand work to other agents, as subagents or in workflows. Forty similar edits suit a dynamic workflow: a program that the agent writes itself, which runs many agents in the background and combines what they produce. The team does not author that program. For the two repositories with unusual build setups, the same orchestration feature lets the agent consult an advisor model.

**Keeping watch.** Every agent in a multiagent session works in a session thread, and four operations apply to threads:

- list them, to see which exist;
- stream one, to follow an agent's work;
- interrupt one, if its agent is editing the wrong package;
- archive one.